A price-comparison startup opened its agent's internet access fully. The founder had heard that dangerous sites are blocked anyway and assumed the agent would stay near the handful of shops it was asked about.

That reading overstates the protection. In a Claude Managed Agents (beta) cloud environment, `unrestricted` networking lets code in the sandbox, the agent's isolated Linux container, send requests to any internet host except those on a general safety blocklist. The blocklist is not an allowlist. It puts no limit on which other sites the agent reaches, and it does not govern what the agent does on them.

If the startup can name its shops, `limited` networking with an explicit list gives the boundary the founder expected:

```json
{
  "type": "limited",
  "allowed_hosts": ["shop.example.com"]
}
```